**I have bypass permissions available in my terminal session, but I'm in plan mode right now. Claude Code's shell commands still get checked while it plans, correct?**

Don't count on it. In an interactive terminal session with bypass permissions available, commands that Claude runs while planning can execute with no permission prompt and no review by the auto mode classifier, the model that otherwise vets actions in your place.

Plan mode has several rules for shell commands, and the first match wins. This case is evaluated first, so it overrides both the classifier review tied to `useAutoModeDuringPlan` and the rule that prompts for approval. A shell command that runs during planning can change your files.